# Code review: a small MDM profile for Claude Desktop

The change under review adds a device profile for Claude Desktop with three keys, and a firewall rule that blocks the Sentry hosts. The profile's contents, in outline:

```text
disableAutoUpdates = true
disableWslSessions = true
egressProxyUrl     = (empty)
```

**Scope of the profile.** All three are app-behavior keys. From v18.19841.1 (2026-12-01), a profile that set only such keys overrode user and server values just for the keys it names and for the keys that could undo them. Every other user or server value applies from the first launch of that version. If the intent is to enforce another app-behavior key, it has to be set in this profile.

**The empty `egressProxyUrl`.** An empty value is not neutral. A key that the profile names with an empty or unreadable value still overrides user and server values for that key. Give it a value, or remove the line if the user or server value should apply.

**Side effect of `disableAutoUpdates`.** In v7.37095.0 (2026-11-24), local Code sessions began to update plugins automatically from marketplaces that have auto-update on in Claude Code. With `disableAutoUpdates` set to `true`, those plugin updates stop as well, unless Claude Code's own settings allow them. The same happens when `disableNonessentialTelemetry` is `true` or `userPluginMarketplacesEnabled` is `false`. Please confirm that this is wanted.

**The firewall rule.** The description says that blocking Sentry stops crash reports. That no longer holds for updated devices. A breaking change under `disableEssentialTelemetry` in v18.19841.1 sent crash and error reports to `claude.ai` instead. Only earlier versions still use the Sentry hosts.